# Design note: the boundaries around designs and decks in Claude Desktop on 3P

Designs and slide decks made in Claude Desktop on third-party (3P) have limits on what they load and on where they travel. Support teams can answer many questions from three boundaries.

**The web.** While it is open in Claude Desktop, a design or deck doesn't fetch images, fonts, or scripts from the web. The exported HTML file behaves differently, since it can load them once someone opens it in a browser. Links lead outward: in 18.57950.0 or later they open in the user's web browser. The exception, in 20.10192.0 or later, is a link to another design or deck of the same user, which opens in Claude Desktop. Decks can also play videos from some sites in 20.3155.0 or later.

**A move to Claude Enterprise.** The migration doesn't carry designs, decks, or the design systems that users added on the computer. A design system is a folder of brand files that Claude follows when it creates designs and slides. Users should export the designs and decks they need to files before the move, and the originals remain on the computer.

**Imports and exports.** Two other paths do carry designs and decks:

| Path | Includes designs and decks from |
| - | - |
| Automatic import of earlier third-party sessions | 7.37095.0 |
| Claude Desktop export | 18.19841.0 |

Neither path includes design systems added on the computer. A user who wants them on a new device has to add them there again.